Study sessions in a flashcard-generating app grew in token count after a switch from Claude Haiku 4.5 to Claude Haiku 5.5, even though the request code was otherwise unchanged. The developer is also considering Claude Mythos 5.2 and wonders whether it would act like the old setup.

The difference comes from default thinking preservation on the Claude API. If a request doesn't include the `clear_thinking_20251015` strategy, Claude Haiku 4.5 and earlier keep thinking only for the turn in progress. Claude Haiku 5.5 and later keep all prior thinking. Every Fable and Mythos model also keeps all prior thinking, so Claude Mythos 5.2 matches Claude Haiku 5.5 in this respect.

To clear earlier `thinking` blocks more aggressively, the developer includes `clear_thinking_20251015`, which overrides the default, and sets `keep`. The strategy is part of context editing, a beta feature enabled with the `context-management-2025-06-27` header.